**`decision_type` and `decision_source` on `claude_code.tool_result`**

`decision_type` on Claude Code's OpenTelemetry event `claude_code.tool_result` is always `"accept"`. The event is emitted only after a tool runs, and a rejected call produces no tool result. `decision_source` says where the permission decision came from and takes one of four values: `"config"`, `"hook"`, `"user_permanent"` or `"user_temporary"`. The sources `"user_abort"` and `"user_reject"` apply only to rejections, so they never appear on this event.